# The two in-code ways to shape a system prompt in the Claude Agent SDK

Of the four customization methods in the Claude Agent SDK, two are files and two are code. CLAUDE.md and output styles persist on disk. The other two, `systemPrompt` with `append` and a custom `systemPrompt`, are options passed when a session starts. All four can be compared by where they live, how they are shared, and how much of the `claude_code` preset survives. That preset is the system prompt of the Claude Code CLI.

## What the in-code pair has in common

Each lasts for the session only. Each is managed in code and enters version control along with that code. To use the same text in another program, you duplicate it.

## Append: add to the preset

Appending keeps the preset and places your instructions after it. In TypeScript the option is:

```typescript
systemPrompt: { type: "preset", preset: "claude_code", append: "..." }
```

In Python it is:

```python
system_prompt={"type": "preset", "preset": "claude_code", "append": "..."}
```

This form permits additions and nothing more. Tool guidance is preserved and built-in safety is maintained, which makes it the lowest-risk customization for a coding tool that a human watches and steers.

## Custom string: replace the preset

Passing your own string hands you complete control over the prompt. The preset's tool guidance is lost unless your text includes it, and safety instructions are present only if you add them. This option suits an agent with a different surface, identity or permission model, or one that doesn't do coding work.

| | Append | Custom string |
| - | - | - |
| Customization | Additions only | Complete control |
| Tool guidance | Preserved | Lost unless included |
| Built-in safety | Maintained | Must be added |